**Writing a confined text editor handler in Python**

With the Claude API's text editor tool (`text_editor_20250728`), Claude names a file in `path` and your code does the work. That `path` comes from the model and can't be trusted, so `open()`, `writeFile` or `unlink` should never receive the raw value. Fix a project root, canonicalize each path with the language's own utilities, and verify containment before any command executes.

```python
from pathlib import Path
from urllib.parse import unquote

ROOT = Path("/srv/project").resolve()

def safe_path(raw):
    target = (ROOT / unquote(raw)).resolve()
    if not target.is_relative_to(ROOT):
        raise ValueError("path escapes the project root")
    return target

def str_replace(tool_use_id, args):
    try:
        target = safe_path(args["path"])
        text = target.read_text()
        count = text.count(args["old_str"])
        if count != 1:
            raise ValueError(f"expected 1 match, found {count}")
        target.write_text(text.replace(args["old_str"], args["new_str"]))
        return {"type": "tool_result", "tool_use_id": tool_use_id,
                "content": "Replaced 1 occurrence"}
    except (ValueError, OSError) as err:
        return {"type": "tool_result", "tool_use_id": tool_use_id,
                "content": str(err), "is_error": True}
```

The escapes to reject are `..` segments, symlinks that lead out, absolute paths outside the root, and URL-encoded traversal such as `%2e%2e%2f`. Here `unquote` decodes the last kind so that `resolve()` and `is_relative_to` can judge it.

The count check enforces the contract of `str_replace`: one occurrence is replaced, while none or many is a failure.

Both kinds of failure leave through the same exit. The handler returns a `tool_result` with the error text and `is_error` set, so Claude can recover. The bash tool reports errors in that same form.

`str_replace` is one of four commands. The others, `create`, `insert` and `view`, need `safe_path` too. That includes `view`, which takes `path` with an optional `view_range` and returns file contents or a directory listing.